The "undiscovered usage" prompt is one of John Albert's favorite Claude workflows on Anthropic's business development team, according to his August 7, 2026 article. It considers an account executive's (AE's) full book and finds account-level usage signals where there is no sales opportunity yet, which he says is often a great signal to begin reaching out. The team also uses Claude for ad-hoc requests from AEs, such as a dashboard of usage trends for a top account.